`LanguageModel` is a protocol in Apple's Foundation Models framework, and the beta Swift package Claude for Foundation Models makes Claude conform to it. Because of that conformance, an app controls Claude through `LanguageModelSession`, the API it already uses for Apple's on-device model. Calls to `respond(to:)`, streaming, guided generation, and tool calling behave as they do with the on-device model.

```swift
let session = LanguageModelSession(model: model) // model is a ClaudeLanguageModel
let response = try await session.respond(to: "Plan a 4-day trip to Buenos Aires.")
```